# Checklist before changing the `model` value in code that prefills

Swapping a model name in a Claude Messages API request can break code whose `messages` list ends with a developer-written `assistant` message, known as a prefill. Work through these items first.

1. **Confirm the status of the current model.** Claude Sonnet 4.5 is retired on Anthropic-operated platforms, and Claude Opus 4.5 is deprecated there. On a partner-operated platform, the partner sets the retirement schedule. A retired model fails every request, prefilled or not.
2. **Check whether the target takes a prefill.** Only Claude 4.5 and earlier models do, while they remain unretired on the platform in use. All others return a 400 error, and the recommended replacements for Claude Opus 4.5 and Claude Sonnet 4.5 fall in that group. Pinning a different API version doesn't help, because acceptance depends on the model.
3. **Make a `user` message the last entry** in `messages`.
4. **Move schema-shaped JSON to structured outputs.** This feature makes the response follow a schema. An `enum` restricts a value to a fixed list of options, though on Claude 5.5 and earlier models the capitalization is an exception.
5. **Move other formats to the system prompt.** Describe the format in the request's `system` field. If the prefill existed to skip a preamble, ask there for a direct answer.
6. **Add validation.** A system prompt instruction, unlike a prefill, doesn't guarantee the opening of the response, so inspect the returned text in code.
7. **Look up the thinking default** if the new prompt tells Claude to reason in its thinking. `claude-opus-5-6` has thinking on without any setting. A Claude 4.6 or later model that has it off by default needs `thinking: {"type": "adaptive"}` in the request.